**Q: Someone told me Genspark rebuilt its product after its CTO ran an experiment at home with a Claude model. True?**

That's accurate, according to Anthropic's Genspark customer story. In early 2025, CTO Kay Zhu tried an agent loop, in which the model picks each next step itself, at home with Claude Sonnet 3.7, the newest Claude release at the time. "To my surprise, it was very intelligent," he said. "It knew when to stop and knew which tools to call. When some tool returned an error message, it would know what alternative way to try." That ability to recover from errors was the missing piece after two years of failed tests with other frontier releases, and Genspark rewrote the product around it.